`anthropic.NewBetaCacheControlEphemeralParam()` supplies the `CacheControl` value that marks a text block for prompt caching in the Go SDK for the Claude API. A handler used with the beta tool runner places it on the `BetaTextBlockParam` held in the `OfText` field of the union it returns, alongside a `nil` error:

```go
return anthropic.BetaToolResultBlockParamContentUnion{
	OfText: &anthropic.BetaTextBlockParam{
		Text:         fmt.Sprintf("Found 3 documents matching: %s", input.Query),
		CacheControl: anthropic.NewBetaCacheControlEphemeralParam(),
	},
}, nil
```

Here `input` is the handler's typed argument, with a `Query` field.